At a conference check-in kiosk running on Go, Claude chats with arriving attendees. The developer saves what each visitor types but has been rebuilding Claude's side of the exchange by hand, and it feels clumsy.

In the Anthropic Go SDK, the caller owns the history as a `[]anthropic.MessageParam` slice and passes it as `Messages` on every `client.Messages.New` call. No manual rebuilding is needed, since `message.ToParam()` converts a reply into an entry for that slice. The visitor's next line follows it as a new user message:

```go
messages = append(messages, message.ToParam())
messages = append(messages, anthropic.NewUserMessage(
	anthropic.NewTextBlock("My full name is John Doe"),
))

message, err = client.Messages.New(context.TODO(), anthropic.MessageNewParams{
	Model:     anthropic.ModelClaudeOpus5_6,
	Messages:  messages,
	MaxTokens: 1024,
})
```

The second request therefore carries the first question, Claude's answer and the new turn, in that order.